Prompts for Claude Opus 4.5 deserve a vocabulary check whenever thinking is disabled. In that configuration the model is particularly sensitive to "think" and to variants of the word. This matters for chain-of-thought prompting, which asks Claude to work through a problem before answering. Alternatives to try are "consider," "evaluate," and "reason through." For instance, "Think about which database index fits" can become "Evaluate which database index fits."